**Porting tools from the Messages API to Managed Agents**

*We're moving a prototype to Claude Managed Agents. I figure I redefine every capability as a custom tool and register it exactly the way I did before. Correct?*

Two adjustments to that plan. First, Claude Managed Agents comes with a built-in toolset, and Claude uses it autonomously within a session. Compare it with your prototype's tools before rebuilding anything.

Second, custom tools are supported, but Managed Agents has its own way of adding them. Don't assume the Messages API routine, where you pass a `tools` parameter on each request, carries over unchanged. Follow the Managed Agents procedure for custom tools for whatever the built-in toolset doesn't cover.